**The `/zoom/events` suffix**

`/zoom/events` is the suffix that the endpoint URL must carry when it is added to a Zoom event subscription, according to the "Required Marketplace Wiring" list in the Zoom plugin's Rivet getting-started pattern. The plugin belongs to the partner-built folder of Anthropic's knowledge-work-plugins repository. The requirement accompanies its minimal Team Chat app, which registers a handler for the `chat_message.sent` webhook event on a Rivet `TeamChatClient`.